# Lookup table: stop reason, tool call and action

This table serves a TypeScript program that streams with the Claude API's beta tool runner (`client.beta.messages.toolRunner`, `stream: true`). After each turn, the program calls `finalMessage()`, reads `stop_reason`, and notes whether the content includes a `tool_use` block, which is Claude's request to run a tool. The numbered rows are tested in order.

| Order | `stop_reason` | `tool_use` block | Action |
|---|---|---|---|
| 1 | `refusal` | present or absent | `break` |
| 2 | `end_turn` | present | `break` |
| 3 | anything except `tool_use` or `pause_turn` | present | throw |
| 4 | `schema_enforcement_failed` | absent (row 3 catches the other case) | throw |
| none | whatever passes all four | – | continue normally |

**Rows 1 and 2 both trace back to refusals.** A refusal may land in the middle of a tool call's input, so tools from a refused turn must never execute. A fallback adds a second route: the turn can finish with `end_turn` while still holding the call that the refused model made. The loop exits there too, with nothing executed.

**Row 3 exempts two values.** `tool_use` is the ordinary signal for a tool call. `pause_turn` is equally safe and does not mean the input was truncated. From `@anthropic-ai/sdk` 0.121.0, the runner resumes a paused turn by itself.

**`max_tokens` depends on the third column.** With a `tool_use` block, it matches row 3 and throws. Without one, it matches no row and raises no error: the loop finishes, and the runner returns the shortened text as its final message.